Most of a wedding-planning app already runs on Claude API version `2026-10-21`. One piece remains: a seating-chart helper that calls a Claude model numbered 4.6 through Amazon Bedrock. Its developer wants every service on the same API version and wonders whether the helper can be flipped over like the others.

It can't, as long as it uses that model. On Amazon Bedrock, `2026-10-21` is available only for Claude 4.7 and later models, so a Bedrock call to a model numbered 4.6 or lower has no access to it.

The order of work is fixed. First the developer switches the seating-chart calls to a Claude 4.7 or later model. After that, those calls can move to `2026-10-21`. Until the model changes, the helper keeps the API version it uses today.